**Q: Am I right that detaching a Claude Tag Bundle a second time gives an error, even though the first detach worked?**

You are right: a repeated detach returns 404. Detach Bundle, in the Claude platform's beta organization API, removes a Claude Tag Bundle from a Slack channel or a Slack workspace:

```
DELETE /v1/organizations/claude_tag/bundles/{bundle_id}/targets/{target_id}
```

Here `target_id` identifies the Bundle Target, the record of the attachment you want to remove. Attaching behaves differently when repeated: attaching a Bundle to a channel or workspace it is already attached to returns the existing Bundle Target. A cleanup script that retries the `DELETE` after a successful detach should expect the 404.